# Worked example: what the Claude apps gateway meters

A Claude apps gateway has an `admin:` block and this `pricing` block, which sets Sonnet 4.6 rates for the upstream (inference destination) `bedrock-eu` and meters every amount at 85%:

```yaml
pricing:
  multiplier: 0.85
  overrides:
    - upstream: bedrock-eu
      model: claude-sonnet-4-6
      input: 3.30
      output: 16.50
      cache_read: 0.33
      cache_write: 4.125
```

Suppose a developer's Sonnet 4.6 traffic through `bedrock-eu` totals 1,000,000 input tokens, 100,000 output tokens, 2,000,000 cache-read tokens and one web-search request.

**Pick the row.** Only one row matches here. Had there been several, the spend meter would prefer a row whose `model` is the exact string sent upstream, then one matching the exact ID from the client, then one naming the built-in model.

**Price the usage.** Rates are per million tokens.

| Item | Before multiplier | At 0.85 |
| - | - | - |
| Input | $3.30 | $2.805 |
| Output | $1.65 | $1.4025 |
| Cache read | $0.66 | $0.561 |
| Web search | $0.01 | $0.0085 |
| Total | $5.62 | $4.777 |

Web search shows how far `multiplier` reaches. No override row changes its $0.01 list price, yet the multiplier still applies, as it does to every metered amount, overridden or not. Left unset, `multiplier` is `1`; it accepts values greater than 0 up to 10, with anything above 1 being a markup.

Fast mode gets no separate line for a model that has an override row, since the row's rates replace the higher fast mode rate and fast and standard requests meter alike.

The $4.777 is what the developer's spend cap and the `/effective` endpoint reflect in place of list price. It is a USD estimate.